A bike-share startup's support bot, built on the Messages API, gets errors whenever it tries to look up dock availability. The lookup lives on an MCP server in Kubernetes, attached through MCP tunnels on Claude Platform and deployed with the Anthropic Helm chart. The developer has been reinstalling and guessing.

Start with the logs of the proxy and `cloudflared` containers in the tunnel pod:

```bash
kubectl -n mcp-tunnel logs deploy/mcp-tunnel -c mcp-proxy
kubectl -n mcp-tunnel logs deploy/mcp-tunnel -c cloudflared
```

Then consult Anthropic's troubleshooting guide for MCP tunnels at https://platform.claude.com/docs/en/agents-and-tools/mcp-tunnels/troubleshooting, which diagnoses three kinds of problem: connectivity, TLS and routing. Each has a counterpart in the deployment. The cluster needs outbound access to `api.anthropic.com` (443 TCP) and the tunnel edge (7844 TCP and UDP). Certificate expiry is the operator's to monitor. The URL's `<route>` must be a key from `gateway.config.routes`.

MCP tunnels are in research preview, available by requesting access.